To rank documents by closeness to a query, three functions are usable with embeddings from Voyage AI: Euclidean distance, cosine similarity, and the dot product. Switching from cosine similarity to Euclidean distance leaves the ranking unchanged, and swapping it for the dot product gives an equivalent measure that is faster to calculate. All of this holds because Voyage AI normalizes its embedding vectors to length 1. In Python with NumPy, `np.dot(doc_embds, query_embd)` on a list of document vectors and one query vector thus yields cosine similarities.